Timing matters when an application starts using outcome grading in Claude Managed Agents and wants a webhook for each grader iteration. If the sessions run first and the endpoint adds `session.outcome_evaluation_ended` later, the iterations that already finished produce no delivery, then or ever. Recipients are fixed at the instant an event is emitted, and older events are not sent to newcomers. This rule is known as subscription scope, and it means the type should be selected ahead of the work.